# Troubleshooting failed workflow runs in Claude Managed Agents

Claude Managed Agents (beta header `managed-agents-2026-04-01`) supports dynamic workflows, in which an agent starts a workflow run to spread work with many pieces across threads. A thread is a context-isolated event stream inside the session. When a run fails, first establish whether it was ever created.

**No run appeared, and the agent's tool call returned an error.** Look for a `workflow_run.error` event. If it has `workflow_run_id: null` and `error.type: "max_workflow_runs_error"`, the session was already at its limit of open runs, which is 10 by default. Idle runs count toward those 10. Runs that have ended do not, since nothing caps how many runs a session has over its whole life. More generally, any workflow that the server refuses at the start produces a `workflow_run.error` and no run.

**The run started and then ended with an error.** Read `result.error.type`:

| Value | Cause |
|---|---|
| `"thread_limit_error"` | The run went over the server's limit on threads over its life, which is 1,000. |
| `"timeout_error"` | The run outlived its lifetime, 24 hours by default. |
| `"unknown_error"` | The run went over one of the server's other workflow limits. |
| `"program_error"` | The workflow broke a rule for workflows that is not a limit. |

A `workflow_run.error` event precedes the end of the run in the last two cases.

**The run had more than 1,000 threads.** This can happen. The count might pass 1,000, so code should not treat that number as a hard ceiling.

**The run timed out although it was paused.** A pause might not stop the lifetime from passing. Check also whether the agent chose a shorter lifetime than 24 hours, which it can do. Client code has no way to set the lifetime.